Parallel tool calling in the Messages API cuts latency. Claude asks for several tools in one response and the application runs them together, so the user doesn't wait for each call in turn. In a Claude Academy demo recorded in September 2026 on Claude Sonnet 5 (`claude-sonnet-5`), a job-site check with three independent lookups took 19.9 seconds with one tool call at a time and 10.8 seconds with parallel tool calls. Results may differ on newer models.